Two automations at a news publisher sometimes touch the same Slack channel at once: one adds Claude to breaking-story channels, and another tidies up old ones. After a collision, the first saves the channel ID from the error response, and later calls with that ID fail.

The Claude Tag API, a beta limited to Claude Enterprise organizations, reports this collision as `slack_channel_set_up_settings_conflict` with status `409`. Another change overlapped the setup request, so the request stored no setting, apart from the reply mode exception.

Channel setup errors return an ID in `error.details.slack_channel_id`, but for this code you shouldn't rely on it. The overlapping change might have removed or replaced the channel. The publisher's automation should avoid saving that ID, decide whether the setup is still needed, and if so send the setup request again.